**Defaults and What Overrides Them in `ant`**

Much of the behavior of `ant`, the Claude API's command-line tool, is decided by a default that a flag can change. Four such settings show how far each override reaches.

*Output format.* A command that creates or modifies a resource uses `auto`, meaning indented JSON. A list or retrieve command looks at its destination: a terminal gets the interactive explorer (a text interface for browsing responses), and a pipe gets indented JSON. `--format` wins over both defaults.

*Beta header.* Commands whose resource starts with `beta:` choose the appropriate `anthropic-beta` header and send it without being asked. `--beta <header>` exists solely to substitute another value, for instance to opt into a different schema version.

*Credentials.* `--profile` names the profile for a single command. It beats the `ANTHROPIC_API_KEY` and `ANTHROPIC_AUTH_TOKEN` environment variables, provided the latest version of `ant` is installed.

*Color.* Left alone, `ant` colors standard output only when a terminal receives it. `--color` turns coloring on and `--no-color` turns it off. Both flags prevail over the `NO_COLOR` variable, while `FORCE_COLOR` stays out of their reach.

| Setting | Flag | Limit or condition |
| --- | --- | --- |
| Format | `--format` | Replaces either default |
| Beta header | `--beta` | Only for overriding the automatic header |
| Profile | `--profile` | Precedence holds in the latest version |
| Color | `--color`, `--no-color` | Cannot override `FORCE_COLOR` |

Among the environment variables named here, `FORCE_COLOR` is the one that a flag does not override.